A museum's web developer wants to give a Claude agent on Amazon Bedrock its standing instructions, point it at a folder of skills and tag it with the owning team. The `anthropic_beta_bedrock_agent` resource in the Anthropic Terraform provider, which manages Claude Managed Agents agents, has an optional argument for each.

The `system` argument is the system prompt, and `description` says what the agent does. The `skills` argument lists folders of skills available to the agent, with a maximum of 20. The `metadata` argument holds arbitrary key-value pairs: up to 16 pairs, with keys up to 64 characters and values up to 512 characters.

```terraform
description = "A general-purpose starter agent."
system      = "You answer questions about the collection."
skills      = [{ sandbox_path = { path = "/workspace/skills" } }]
metadata    = { team = "web" }
```